**Does turning off the Compliance API at the parent cover every linked organization?**

*We run a Claude Enterprise tenant with several organizations under one parent. My understanding is that disabling the Compliance API at the parent shuts it down everywhere. Correct?*

Not everywhere. The parent organization centralizes identity, SSO, and SCIM, and the workload organizations beneath it are its linked organizations. Turning off the Compliance API for the parent leaves it on for any linked Claude Console organization with Enterprise Frontier Safeguards.

While the parent's API is off, such an organization can use only some endpoints: the Activity Feed, the transparency log, Safety Cases and Safety Notices, and flagged messages. Those calls need a credential restricted to that organization. Activities that belong to the parent, such as member sign-ins and group changes, aren't recorded.